A sports analyst's in-house developer has a bot that joins coaching calls on Zoom, but no pictures ever reach the code that should analyze them. A teammate's copy fails even earlier, at sign-in. The partner-built Zoom plugin's skill for the Zoom Meeting SDK for Windows addresses both cases. When no video frames are received, the skill says `StartRawRecording()` must be called first. In its example, that happens on the recording controller before the renderer is created and subscribed:

```cpp
IMeetingRecordingController* recordCtrl =
    meetingService->GetMeetingRecordingController();

SDKError canStart = recordCtrl->CanStartRawRecording();
if (canStart != SDKERR_SUCCESS) {
    std::cout << "Cannot start recording: " << canStart << std::endl;
    return false;
}

recordCtrl->StartRawRecording();
```

When authentication fails, the skill's advice is to check the JWT token and the error codes, and it points to `troubleshooting/common-issues.md`. The video case is covered in `examples/raw-video-capture.md`.